**Q: I'm going through our logs after moving a service to Claude Sonnet 5.5, and I want to find the calls that still turn on thinking the old way. What text does the API send back for those?**

When a Messages API request to Claude Sonnet 5.5 (`claude-sonnet-5-5`) carries the legacy `thinking={"type": "enabled", ...}` configuration, the response is a 400 error with this message:

```
"thinking.type.enabled" is not supported for this model. Use "thinking.type.adaptive" and "output_config.effort" to control thinking behavior.
```

The error's type is `invalid_request_error`, so searching your logs for `thinking.type.enabled` should surface these failures. The message names the two replacement settings. `thinking.type.adaptive` refers to `thinking={"type": "adaptive"}`, the mode in which Claude Sonnet 5.5 decides how much to reason. `output_config.effort` refers to `output_config={"effort": ...}`, the setting that controls how hard it thinks.